**Q: I published a spending chart from a Claude chat and later deleted the chat. That wipes the chart too, doesn't it?**

It doesn't. An artifact (such as that chart) published from a chat that used your Personal Finance linked accounts stays until you delete the artifact itself, even when the chat is gone. It may contain data from your bank accounts, and Claude asks before publishing it.

Shared chat links deserve similar care. Anyone viewing the link sees your messages and Claude's replies, including figures from your accounts, and the link can also display a chart or artifact that Claude made. Personal Finance is a beta feature for Pro, Max, and Ultra plans in the US only.